**Questions about memory stores in limited-networking sandboxes**

These answers cover Claude Managed Agents, which is in beta (header `managed-agents-2026-04-01`), when the agent's cloud sandbox uses `limited` networking and code inside it can reach `api.anthropic.com`. The Claude API rejects some calls from those sandboxes.

*Does my agent lose the memory store mounted in its sandbox?*
No. Mounted memory stores keep working. The memory store restrictions apply only to Claude API calls made from the sandbox.

*My cleanup script deletes old memory stores through the Claude API from inside the sandbox. It uses a key from the organization that runs the session. Is that safe?*
That call fails. Deleting a memory store is rejected with a key from any organization, including the one that runs the session. Run the cleanup outside the sandbox.

*The same script reads a session before it deletes anything. Does that fail too?*
It depends on who owns the key. Reading a session is not affected when the key comes from the session's organization, and it fails when the key comes from another Claude organization.

*Which other kinds of sandbox activity should I look at?*
Changing memory stores with API calls is one example among several. The restrictions also matter when sandbox code saves vault credentials, redeems a fallback credit, uses a key or token from another Claude organization, or creates or updates agents, sessions, environments, or deployments. They matter as well when a self-hosted worker runs inside the sandbox.

*One of those calls succeeded in my last test. Can it stay where it is?*
A success doesn't settle it. Some of the errors reach sandboxes in stages, so a call that works now might still need to move out.